**What counts as success when testing a telemetry destination**

Only a 2xx answer from the destination makes a Claude API telemetry destination test pass. In that case `result` is an object with `type: "success"`, named `TelemetryDestinationTestSuccess`. Every other outcome, such as a 403 answer or a timeout, means the span was not delivered. The `result` then has `type: "failure"` and explains the cause in its `error` string; that object is named `TelemetryDestinationTestFailure`.